A handler that receives only the JSON data of a Claude Messages API stream event can still identify which event it has, because the data includes the event's `type`.

```sse
event: error
data: {"type": "error", "error": {"type": "overloaded_error", "message": "Overloaded"}}
```

In this raw server-sent event, the top-level `type` of `error` matches the first line. That line holds the SSE event name, which each event has, as in `event: message_stop`.